A team that needs a data-driven roadmap, a sprint plan set against its capacity, or a map of the dependencies between its items can have Claude produce these with Craft.io connected. The Claude marketplace listing for Craft.io, a product management platform, gathers those three tasks into a single capability named "Execution planning."